Some authorization servers reject `offline_access` as an unknown scope. Claude Desktop on 3P requests that scope by default in access-token mode (`bearerTokenType` set to `access_token`), because it makes the identity provider return a refresh token that enables silent refresh. For such a server, and only then, the administrator puts the server's own refresh-token scope into `scopes` and sets a boolean in `inferenceIdpOidc` (version 2.7032.0 and later) from its default of true to false. That boolean is `appendOfflineAccess`:

```json
{
  "inferenceIdpOidc": {
    "clientId": "<client-id>",
    "issuer": "https://<issuer-host>",
    "bearerTokenType": "access_token",
    "scopes": "<api-scope> <refresh-token-scope>",
    "appendOfflineAccess": false
  }
}
```